**When the server-side classifier cites a broad policy**

Claude Code's auto mode, which checks tool calls with a classifier instead of asking you about routine actions, sometimes stops a call on the server side and explains the block with a wide policy. You can recognize this kind of denial by the bracketed name attached to it. The five names are `[Unauthorized Access]`, `[Unsanctioned Communication]`, `[Destructive or Unwanted Actions]`, `[Undermining Oversight]` and `[Sensitive Information Leakage]`.